Both Claude Models on Google Cloud (Anthropic managed) and Claude Models on Google Cloud (Google managed) have classifier refusals available through the Messages API. These are responses that end before any output or partway through because a safety classifier declined the request. One twelve-model list serves both: Claude Fable 5.2, Claude Mythos 5.2, Claude Fable 5.1, Claude Mythos 5.1, Claude Fable 5, Claude Mythos 5, Claude Opus 5.6, Claude Opus 5.5, Claude Opus 5, Claude Sonnet 5.6, Claude Sonnet 5.5 and Claude Haiku 5.5.